To register an OpenTelemetry destination in the Claude API that doesn't receive traces yet, you have to say so, because trace delivery is on by default at creation. The switch takes true or false and never `null`. It sits beside `content_mode`, `endpoint_url` and `max_content_bytes` in an optional object whose settings all fall back to defaults when the object is absent. That object is `traces`, and the switch is `traces.enabled`.

```json
{
  "endpoint_url": "https://gateway.example.com",
  "workspaces": { "type": "all" },
  "traces": { "enabled": false }
}
```